**Recovering runs after both an interrupt and a budget stop**

When a Claude Managed Agents (beta) session is at its cap and one of its workflow runs was paused by an interrupt, adjusting the budget is only half the fix. The client first changes or removes the budget, then asks the agent in a `user.message` to continue its runs. This applies even if the interrupt came after the cap was reached. Runs that the budget itself paused need no message, and the accepted update marks each of them with a `workflow_run.status_running` event.